An agent workflow can receive rich, structured instructions that are found and used through the Model Context Protocol (MCP) itself. Under the 2026-07-28 specification, this lies beyond the core protocol, so it is opt-in: the client (the connector in the host application) and the server must each explicitly support it. The optional extension offering these instructions is named Skills over MCP.